The project plan at an interior-design software firm repeats "accept terms, connect storage, create workspaces" under every client's name. Its clients want to choose who keeps the safety data from their Claude requests.

That plan overcounts the work. With Enterprise Frontier Safeguards (EFS), in beta for customer traffic on select models, a company approved by Anthropic sets up its organization once, at the start. It accepts the terms, connects its bucket and creates its workspaces. Every path begins with this same step.

Two answers decide what follows. The first is whether the offering is promptable, meaning end users can send open-ended prompts and get open-ended output. The second is who holds the key and the bucket where safety data lands: the firm or the customer. Together they determine whether customers must be eligible, whether one user profile can cover the whole application, and whether a customer's own bucket and key get set up.